**Pricing without repeat questions in Claude for Manufacturing**

For `quote-build` and `daily-production-report` to put prices on their output without asking a second time, they need real numbers, and knowing who keeps those numbers is not enough. Setup therefore gathers the values themselves for downtime cost per hour, margin rules, burden rate and labor rate. The complete handling rule lives in `shared/secret-config.md`. These four items are the commercial rates, and Step 10 of the `onboarding` skill in the Claude for Manufacturing plugin is where they are captured.